**Granting a gateway container access to Bedrock**

For Claude Code sessions to reach Claude models on Amazon Bedrock without developers holding model credentials, the container in the middle must be authorized to call Bedrock. It needs `bedrock:InvokeModel`, `bedrock:InvokeModelWithResponseStream`, and `bedrock:CountTokens`. An EKS deployment receives them through IAM Roles for Service Accounts (IRSA), while an ECS on Fargate service receives them through its task role. In both cases the permissions belong to the IAM role that Claude apps gateway runs with in its AWS example deployment.